**Wildcards and the `skills` option in the Claude Agent SDK**

The `skills` option on `query()` takes a list of exact Agent Skill names in the Claude Agent SDK, and wildcards are not accepted in it. A bare `*` or a `:*` suffix such as `docs:*` gets the list rejected in TypeScript Agent SDK 0.3.221 and later and in Python Agent SDK 0.2.129 and later. List each skill by its exact name. To let Claude invoke every discovered skill, set the option to `"all"`.

```python
from claude_agent_sdk import ClaudeAgentOptions

# Python
rejected = ClaudeAgentOptions(skills=["*"])  # query() rejects this
every_skill = ClaudeAgentOptions(skills="all")
```